On an EC2 instance, a Java client for Claude in Amazon Bedrock (the `bedrock-mantle` endpoint) can find its region in instance metadata. The lookup uses the default AWS Region provider chain, which checks the AWS config file too, and one call switches it on:

```java
AnthropicClient client = AnthropicOkHttpClient.builder()
    .backend(BedrockMantleBackend.fromEnv())
    .build();
```

Without `BedrockMantleBackend.fromEnv()`, the Java SDK doesn't read the environment. The SDKs for other languages use a region passed at creation or the `AWS_REGION` variable, and when both are absent they try `AWS_DEFAULT_REGION`.